# Case study: a recipe generator that stopped showing a spinner

A cooking site used the Claude API to write recipes from whatever ingredients a visitor typed in. Each request produced a title, an ingredient list and a dozen steps, and the page displayed a spinner until all of it had been generated. Visitors complained that the site felt slow.

The developers turned on streaming, the Claude API feature that has the model begin sending its response before the full output is complete. The title now showed up while the steps were still being written. Seeing output in real time like this can significantly improve how responsive an application seems to the people using it.

Streaming also changed what the site's own code could do. Because the application processes output as it arrives, it no longer sits idle waiting for the last step. It refreshes the page with each new piece of text, and once the ingredient lines have come through it starts building a shopping list in parallel with the rest of the recipe.

The team then had to decide what to measure. Two terms come up often in latency discussions:

- **Baseline latency** covers processing the prompt and generating the response, without considering input and output tokens per second. It gives a general idea of a model's speed.
- **Time to first token (TTFT)** starts when the prompt is sent and ends when the model generates the first token of the response.

TTFT is the one that is particularly relevant when streaming is used to give users a responsive experience, so the developers adopted it as the number to track for the recipe page.